A community theatre's volunteer developer reads that altered chat history can spoil Claude's earlier reasoning. The theatre has a props-tracking agent on Claude Managed Agents and a cue-sheet helper built with the Claude Agent SDK, and he wants to know whether either needs rework.

The mechanism is the prefix check, which tests thinking blocks sent back to a model with preserved thinking against the `system`, `tools`, and messages before them. No work is required when Claude Code, claude.ai, or Claude Managed Agents manages the conversation history, so the props agent can stay as it is. The Claude Agent SDK earns the same exemption on one condition: it manages the history and the system prompt handed to it stays the same. If the cue-sheet helper swaps its system prompt between scenes, that exemption doesn't apply. An application that calls no model with preserved thinking has nothing to change either.